A table of claims deadlines for CA, TX, FL, NY, IL, GA, PA and MI plus a default row, clock management rules, a 7-year retention period for claim files and a 24-hour window for logging written complaints all appear in the closing regulatory section of an invented auto insurance claims manual. None of these figures should be treated as authoritative guidance, because the document is sample data describing a fictional insurer called Acme Insurance. Anthropic keeps it in the claude-cookbooks repository on GitHub, at the path `cost_optimization/assets/policy_manual.md`.